Lena's search code returns a list of nested dictionaries, and she is unsure how to turn that into something Claude can read when answering questions about her sailing club's rulebook. The basic (Level 1) pipeline in the Claude Cookbook's retrieval augmented generation guide, published July 2, 2024, solves this with a short Python function. Here `db` is the guide's in-memory `VectorDB`, which searches stored document chunks by similarity:

```python
def retrieve_base(query, db):
    results = db.search(query, k=3)
    context = ""
    for result in results:
        chunk = result["metadata"]
        context += f"\n{chunk['text']}\n"
    return results, context
```

Setting `k=3` overrides the default of 5 and fetches up to 3 chunks. Each chunk's `text` is appended, with a newline on either side, to one context string. The function returns the raw results and that string, and Lena places the string in the prompt sent to Claude.